Anthropic's autonomy-and-safety sample prompt tells Claude to ask the user before actions that are destructive, hard to reverse, or affect shared systems, such as force-pushing or dropping database tables. Once a person says yes, Claude may proceed. Payments are the exception when the system prompt also contains the "Payments, account numbers, and financial records" block. That block's rule overrides the sample prompt for payments: Claude is told not to send money itself even after approval, and to prepare the request for a person to release.